Anyone still asking the Claude API for "haiku 3" or "haiku 3.5" should be pointed to Claude Haiku 5.5, `claude-haiku-5-5`, because Claude Haiku 3 and Claude Haiku 3.5 are retired there (Amazon Bedrock and Google-managed Claude Models on Google Cloud keep their own schedules). "Haiku 4.5" is a different case. That previous-generation model is still available, and a request naming it uses `claude-haiku-4-5`.